Marking a Model Context Protocol feature for retirement changes the specification, so it has to go through a SEP of its own. An author preparing one must cover which feature is affected (its name, plus links to the prose and, where one exists, the `schema.ts` definition), why it meets the criteria for deprecation, how implementers migrate, and how many months it must stay Deprecated before removal becomes possible. If no migration is needed, the author still has to state that outright. SEP-2596, created 2026-04-17 and now Final, calls this proposal the deprecation SEP.